For a solar-panel installer's planning tool, a developer wants the weather lookup's inputs, explanations and logic in one file, so that what Claude is told matches what the code does.

The Anthropic Java SDK derives a tool from a class. Public fields become parameters, and a method of your own, such as `execute()`, holds the logic. Two Jackson annotations supply the descriptions: `@JsonClassDescription` for the tool and `@JsonPropertyDescription` for each field.

```java
import com.fasterxml.jackson.annotation.JsonClassDescription;
import com.fasterxml.jackson.annotation.JsonPropertyDescription;

enum Unit { CELSIUS, FAHRENHEIT }

@JsonClassDescription("Get the weather in a given location")
static class GetWeather {

    @JsonPropertyDescription("The city and state, e.g. San Francisco, CA")
    public String location;

    @JsonPropertyDescription("The unit of temperature")
    public Unit unit;

    public Weather execute() {
        return new Weather("27C"); // replace with a real lookup
    }
}

static class Weather {
    public String temperature;

    public Weather(String temperature) {
        this.temperature = temperature;
    }
}
```

Register it with `addTool(GetWeather.class)` on the beta `MessageCreateParams` builder. Declare tool classes as top-level or `static` nested, because Jackson Databind cannot instantiate non-static inner classes.